**Decision guide: leaving Claude Opus 4.1**

Anthropic announced the deprecation of Claude Opus 4.1 (`claude-opus-4-1-20250805`) on June 5, 2026, and scheduled its retirement on the Claude API for August 5, 2026. These questions help choose a replacement.

**Do you want the recommended path?** Migrate to Claude Opus 4.8, the target that Anthropic recommends for Claude Opus 4.1 workloads.

**Are you considering Claude Fable 5?** It launched four days after that announcement, on June 9, 2026, under the ID `claude-fable-5`, as the most capable Anthropic model open to all customers. It offers a 1M token context window by default, up to 128k output tokens, and adaptive thinking that is always on.

**Do you run under zero data retention?** If so, Claude Fable 5 is not an option, because it requires 30-day data retention and is unavailable under zero data retention.

**Is Claude Mythos 5 a candidate?** It launched for Project Glasswing participants. The model, `claude-mythos-5`, matches Claude Fable 5 in context window, maximum output and always-on adaptive thinking.

**Does your product show thinking text?** Plan a change whichever of these models you pick. The `thinking.display` setting defaults to `"omitted"` on Claude Opus 4.8, Claude Fable 5 and Claude Mythos 5, as it does on Claude Opus 4.7 and Claude Mythos Preview. On Claude Fable 5 and Claude Mythos 5, `display: "summarized"` brings back readable summaries but never the raw chain of thought, and thinking blocks go back to the same model unchanged in later turns.